Porting code that reads organization-level Claude rate limits from one Anthropic SDK to another involves changing the accessor's spelling. Java and Rust use method calls: `client.organization().rateLimits()` and `client.organization().rate_limits()`. C# and Go capitalize it as `client.Organization.RateLimits`. PHP uses arrows, as in `$client->organization->rateLimits`, and TypeScript writes `client.organization.rateLimits`. All of them reach the organization endpoints of the Rate Limits API, which Python names `client.organization.rate_limits`.